Two services at an e-commerce company, a support bot and a nightly reporting job, use different API keys in the same workspace. The developer assumed that a shopper's stored logins could be used only by the key that registered them. Now a shopper has disconnected her account, and he needs to cut off access.

In Claude Managed Agents (beta), those logins live as credentials inside a vault, the collection of credentials for one end user. Both vaults and credentials are scoped to the workspace. Any API key with access to that workspace can reference them when it creates a session, so the reporting job's key can use the shopper's vault just as the support bot's key can. The way to revoke access is deletion: he removes either the individual credential or the whole vault.